# Zoom Meeting SDK on Electron: The Internal Client and the Support Dashboard

Anthropic's `knowledge-work-plugins` repository on GitHub contains a partner-built Zoom plugin at `partner-built/zoom-plugin`, a Claude plugin for planning, building and debugging Zoom integrations. Its Meeting SDK Electron skill, which deals with embedding Zoom meetings in Electron desktop applications, sketches four kinds of app in `skills/meeting-sdk/electron/concepts/high-level-scenarios.md`: a desktop internal meeting client, a compliance-focused recorder assistant, a support operations dashboard and an AI-assisted desktop meeting copilot. This passage covers the first and the third.

## The desktop internal meeting client

This scenario runs in four stages. A user signs in to the developer's own application. The backend then mints the SDK JWT, the JSON Web Token for the Meeting SDK, so that job belongs to the server side. With the token issued, the Electron app embeds the join and start actions for scheduled meetings. Inside the meeting, controllers take care of mute, video, chat and share.

## The support operations dashboard

Here the users are support agents, who enter support sessions from a desktop app. Their assistance workflows draw on three modules: participants, chat and share. Handling the queue of sessions is left to automation of the waiting room and of host controls.

## Where the two overlap

Chat and share appear in both designs. The internal client lists them among its controllers, alongside mute and video, while the dashboard pairs them with the participants module. The descriptions differ in what else they spell out: the internal client names the sign-in step and the backend-minted SDK JWT, and the dashboard names waiting room and host control automation for queue handling.